When a ferry company's timetable function throws an error, its passenger assistant goes quiet on that question, because the developer's thread dies without replying. In a Claude Managed Agents session with async tools, a custom tool call waits until it has an answer. The Python reference client therefore answers every call that it starts, with `run_custom_tool` standing for the developer's own code and `send` posting one event to the session:

```python
try:
    text, is_error = run_custom_tool(call) or "(no output)", False
except Exception as error:
    text, is_error = f"{call.name} failed: {error}", True
send({
    "type": "user.custom_tool_result",
    "custom_tool_use_id": call.id,
    "content": [{"type": "text", "text": text}],
    "is_error": is_error,
})
```

Success sends the tool's text with `is_error` False, and an empty return becomes "(no output)". An exception is sent with `is_error` True. The agent reads that failure text, so the exception's wording reaches it as written.